**Q: My Claude Max plan is billed through Google Play and I upgraded to Team three days ago. No refund yet. Is something broken?**

Probably not, since three days is still early. When you upgrade to a Claude Team plan from a Pro, Max or Ultra plan purchased through Google Play, Anthropic asks Google Play to cancel your subscription and refund your unused time. Those refunds usually take one to two weeks. One step is yours to do in the meantime: open Google Play and check the subscription's status. If your individual plan still shows as active, cancel it there yourself.